**The reach of `agentpolicy stop`**

`agentpolicy stop` in the openshell-policy reference (anthropics/claude-quickstarts) records a stop as one line in one ledger file, and prints which ledger it wrote to. A dispatcher that reads a different ledger never sees that line, so the command should be run with the dispatcher's own config; given no config, it refuses to run. Its effect ends at the sandboxes listed by this host's OpenShell gateway. Pollers on other hosts carry on, the same agent's sessions on cloud environments are not affected, and nothing is held at the Claude Managed Agents API.